A daily or weekly summary of what happened across a person's connected work tools can be produced without opening each tool in turn. Claude scans the recent activity in all connected sources and writes it up as one structured report that brings forward the important items. The instructions for doing this are the `digest` skill of the Enterprise Search plugin, which Anthropic publishes on GitHub in the repository anthropics/knowledge-work-plugins.